The `customer-inquiry-intake` skill in Anthropic's Claude for Manufacturing plugin limits its hard disqualifiers, the violations that stop the automated sequence with a no-bid recommendation, to those determinable from stated facts. A would-be disqualifier that depends on a missing field becomes a scoring input for the bid/no-bid recommendation instead. The skill's reasoning is that stopping on a blank is guessing and would keep the plant from asking the question that resolves it. Softer issues also stop nothing and carry forward as scoring input: a tight but achievable tolerance, an awkward material, or a date that looks difficult.